**Q: Is there a quick way to back up all my claude.ai/design projects before it closes?**

Yes. On the home page of standalone Claude Design, click "Download," then click "Download everything." That gets every project you own. The download includes your files but not your chats with Claude or your comments, so save anything you need from those separately before the site closes on December 14, 2026.

Organizations with the HIPAA-ready configuration are the exception. There, projects have to be downloaded one at a time, by opening each project and exporting it with "Project HTML" and "Project archive" selected.